`review_date` is an optional, nullable string on the `org_security_control_attestation_updated` activity in the Claude Compliance API feed (`GET /v1/compliance/activities`). It holds the UTC day, written as an ISO 8601 date, on which the security control attestation was due to stop taking effect. The field is absent in two cases: when the attestation had no end date, and when the attestation was cleared.